**Duplicate Claude spans. Misconfiguration or normal?**

It can be either. A request's Anthropic SDK span and its Claude API span share a name, so a trace containing both lists the request two times. That is normal. Compare the span kind or `service.name` to see which span came from where.

The case to fix is a second library that also traces the SDK. Then one of the two should be turned off. To silence the SDK's spans for a client in Python:

```python
from anthropic import Anthropic

quiet_client = Anthropic(open_telemetry=False)
```

`ANTHROPIC_OPEN_TELEMETRY=false` is the environment-variable form. Disabling the other library's tracing works equally well.